**I'm new to this and not very technical. Do I have to write some kind of script to get Autosheet to work on my spreadsheet through Claude?**

No script is needed. With the Autosheet plugin added to Claude, you provide two things: a prompt in plain language that describes what you want, and the URL or ID of the Google Sheet. Autosheet then launches an agent on that spreadsheet. The agent inspects the spreadsheet, plans the steps, performs the work and reports back with the result. For example, you could paste a sheet's link and ask Claude to fix a broken formula, and the agent would look over the sheet before planning and making the change.